A freelance translator keeps refreshing her inbox in case a client writes, and she wants a small piece of code to react to mail for her. Anthropic's Email Agent Demo includes a skill for this. The listener-creator skill, at `email-agent/agent/.claude/skills/listener-creator/SKILL.md` in the claude-agent-sdk-demos GitHub repository, creates event-driven email listeners. A listener is a TypeScript file that monitors email events and runs custom logic when its conditions are met.

She can try it on her own laptop. If she later wanted to offer it to a whole translation agency, the demo would be the wrong tool: Anthropic intends the Email Agent Demo for local development only and says it should not be deployed to production or used at scale.